`airline-code-lookup` belongs to the Amadeus Travel Builder plugin for Claude, made by Amadeus. The component is for writing application code that calls the Amadeus Travel Builder APIs to resolve airline codes into names. It handles both IATA and ICAO airline codes, resolves them to the airline's business name and common name, and supports lookups one at a time or in batches.